"Check your AI use policy with Claude" is a Claude Academy example in the Claude for nonprofits collection. It opens with the question "Can I put our donor list into Claude?" The person asking is a development associate who has thank-you letters to write and takes care with donor information. She raises the question before she connects any tools or shares the list.